Telling a version ID from a memory ID or a store ID takes only the first characters of the string. Every item returned by the Claude API's beta List Memory Versions endpoint on Amazon Bedrock names itself, its memory and its memory store. The store's ID, in `memory_store_id`, begins with `memstore_`. The memory's ID, in `memory_id`, begins with `mem_` and stays valid as a filter after the memory is deleted. The version's own identifier, in `id`, begins with `memver_`.